**Which UUID field a Zoom webinar RTMS payload carries**

A developer extending a Zoom RTMS integration from meetings to webinars should not look for a `webinar_uuid` field, because webinar payloads identify the webinar with the same key that meetings use:

```json
"meeting_uuid": "meeting_uuid"
```

Signing and connecting also work exactly as they do for a meeting, according to the RTMS webhooks reference in the Zoom plugin for Claude. What does change is the event name: Zoom announces that a webinar's RTMS stream is ready by sending `webinar.rtms_started`.